A grandmother is choosing a toy for a three-year-old who lives in a small flat with a newborn sibling. One building set in the results is marked for ages eight and up, and a toy keyboard needs batteries and is loud.

The `search-discovery` skill of the shopping agent in Anthropic's `anthropics/commerce-agents` repository addresses these details when an item is for someone else. The agent is told to surface the practicalities that product attributes carry (sizing, batteries, noise, the age marking) where they matter for this recipient, so the keyboard's batteries and noise would be mentioned. It also reads an age marking against the recipient's age. For the building set, the skill allows two treatments: leave the mismatched item off, or show it with the mismatch stated.